`max_tokens` needs extra room on Claude Opus 5.6 when a Messages API request uses structured outputs or strict tool use, because a response can consume more output tokens than it returns. A value of about twice the expected output, thinking included, is the target. The same code should retry 429 and 529 errors, since the API can return either one when it compiles a JSON output schema.